Installing or upgrading a Claude Enterprise MCP tunnel stack involves two groups of outbound TCP 443 connections that are not runtime traffic. The install or upgrade itself has Helm, the cluster nodes, and Docker connecting to either a registry mirror of your own or `us-docker.pkg.dev`. The verification step that comes first needs `tuf-repo-cdn.sigstore.dev` and `us-docker.pkg.dev`, and the tool that performs it is cosign.